An instructor preparing a course on AI agents is sorting Anthropic's sample code into two piles: things students read and run cell by cell, and things they deploy as working programs. He wonders why the issue-tracker integration is no longer next to the notebooks.

The Linear × Claude Managed Agents example left the anthropics/claude-cookbooks repository because of its form. Claude Managed Agents is Anthropic's hosted runtime for stateful, tool-using agents, and this example is a runnable app rather than a notebook. The notice left at `managed_agents/linear` states the rule: runnable apps belong in claude-quickstarts, and claude-cookbooks keeps the notebook demos.

For his syllabus, that means linking to `managed-agents/linear` in anthropics/claude-quickstarts for the Linear app, and continuing to use claude-cookbooks for notebooks such as `data_analyst_agent.ipynb` and `slack_data_bot.ipynb`.